`/pre-meeting`, a skill of Anthropic's Claude for Financial Advisors plugin, covers the case where the analytics platform's security search itself fails, meaning the platform refuses it or returns an error in place of the resolutions. No position can then be keyed, so there is nothing to build. Claude is told not to ask the advisor for permission to save a portfolio, not even as an offer that waits for the search to work. It goes on as it would for a failed write, and the close in chat names the failed search as the reason the analytics are out of the prep.